# The four states of a commercial rate in Claude for Manufacturing

In Anthropic's Claude for Manufacturing plugin, each commercial rate (labor, burden, margin rules and so on) is always in exactly one of four states, and the plant profile's `### Commercial rates` section records which. The plugin's own example lines show the forms:

```markdown
- **Labor rate:** set in environment (MFG_LABOR_RATE)
- **Labor rate:** confirmed 71.00/hr - given by Pat Doyle, 2026-10-02
- **Labor rate:** placeholder 62.00/hr - assumed from the FY25 budget, not confirmed
- **Labor rate:** not set - see gaps
```

*Set in environment* records the variable's name and never its value. *Confirmed in profile* records who gave the figure and when. Both price the job. A *placeholder* also prices it, but carries the label "placeholder rate — not confirmed". *Not set* does not price the job: the line that the rate feeds is blocked.

Users who cannot set an environment variable, a group that includes every Cowork user, keep their rates in the `## Plant rates` block on the private `Plant rates: <company>` page in their Claude account. Step 10 of the `onboarding` skill writes that block once the plant has seen the values and agreed. Skills locate it through the `rates_path` that `plant_setup.py find` returns (older profiles use their own `### Commercial rates` section) and cite a confirmed, unlabelled rate as "plant profile, confirmed by <name> on <date>".

Confirmed margin rules keep the JSON shape that `MFG_MARGIN_RULES` uses, since margin is rarely a single number:

```markdown
- **Margin rules:** confirmed `{"default":0.32,"by_customer":{"EXAMPLE-AEROSPACE":0.28},"by_job_type":{"prototype":0.45}}` - given by Pat Doyle, 2026-10-02
```

Each rate's origin is written beside its value on the internal artifact, so that an estimator can tell which route priced the job.